**Zoom API call failing with `Access token is expired`. Fix?**

Get a valid token. The REST API troubleshooting guide (`common-issues.md`) in the Zoom plugin, from Anthropic's knowledge-work-plugins GitHub repository, gives the remedy for `Access token is expired` as refreshing the token or requesting a new S2S (server-to-server) token.

The guide treats this message separately from the other token error it lists, `does not contain scopes`, which has a different fix: adding scopes in Marketplace and re-authorizing users for User OAuth. Read the message text before choosing a remedy. For the expiry message, the guide's instruction is only to refresh or to request a new S2S token.